**What does the ip-clause-review skill do when a contract clause is ambiguous about who owns the IP?**

It flags the clause and leaves the call to a lawyer. The ip-clause-review skill, part of the ip-legal plugin in Anthropic's claude-for-legal repository, gives Claude a decision posture for two situations: a clause could be read to allocate intellectual property either way, or it is unclear whether the drafter's chosen words achieve the stated intent. In both cases Claude is told to flag the clause for attorney review and to surface the factors cutting both ways. The instruction is explicit: "Do not silently decide a subjective allocation question." So the review memo lays out the arguments on each side instead of picking an owner.